**Does a per-case timeout cancel the Claude API request?**

*I added a total-time limit for each case in my Claude app's eval runner. When it trips, the request is dead, right?*

Not necessarily. A per-case wall-clock ceiling does two things: it frees the concurrency slot so another case can start, and it stops further retries for the case that ran too long. It can't abort the underlying request. The call that timed out may keep running in the background after your runner has moved on. The ceiling is still needed, because it is the reliable way to get a slot back from a hung stream, but treat it as the runner giving up on the case, not as cancellation.